**Four configurations tied with my best Claude API latency result. Do all four go in the final re-run?**

At most two of them. The final re-run of a measured latency search, where many changes are weighed on an eval, is one fresh full pass holding the baseline (your current setup), each of the two results, and up to two ties per result. The two results are the fastest eligible configuration at no more than the baseline's cost per task and the fastest within your cost limit.

As for which tasks to use: if you set tasks aside from the eval earlier, the re-run runs on those. The numbers from this pass are the ones that get reported.